Aliases and pinned snapshots are explained in "Model IDs and versioning", the Claude Platform page that also covers how model IDs work. It is located at https://platform.claude.com/docs/en/about-claude/models/model-ids-and-versions. A model ID is the identifier of a model on a platform: Claude Opus 5, for example, is `claude-opus-5` on the Claude API and Microsoft Foundry, and `anthropic.claude-opus-5` on Amazon Bedrock. The page is the reference for how such IDs, aliases and pinned snapshots work.